**After deploying `forceLoginOrgUUID`**

`forceLoginOrgUUID` restricts standard Claude Desktop sign-in to the organization named in a device's managed profile. Once the profile reaches the device, restart Claude Desktop. From then on, a user who signs in to standard Claude Desktop with an account that isn't in the organization gets the message "This account is not approved by your enterprise admin". The only action available to that user is to log out.